**The Claude Code plugin format on other surfaces**

The Claude Code plugin format is a directory of components, such as skills, agents, hooks, and MCP servers, usually with a manifest at `.claude-plugin/plugin.json`. The same format also installs on claude.ai and in Cowork. What loads is not identical, though: on claude.ai and in Cowork, a different set of plugin components loads than in Claude Code.